**Q: I administer Claude in our Slack, and I've been planning around a maximum of 20 channel rules. That's the limit, isn't it?**

That figure is out of date. The Claude Code 2.1.293 changelog entry raised the limit on channel rules in Claude Tag admin settings from 20 to 50. The limit of 50 applies to each workspace and also to the organization-wide Slack page.

The same entry lists another Claude Tag change that Slack administrators may notice. Claude in Slack was changed to join announcement channels, meaning channels where only admins can post, without posting its intro.